"If a machine labeled the interviews, who caught its mistakes?" A magazine fact-checker named Hollis put that question in the margin while vetting an article that cited Anthropic's September 2026 report "How people check Claude's work".

The report lays out a review loop. After an LLM grouped the Claude Academy interview transcripts into themes, a human evaluator reviewed at least 10% of every theme to identify coding inconsistencies. The coding rubric, which guided that labeling, was then edited based on the review. Every affected dimension was re-coded in full against the revised rubric. Finally, all newly coded data sets were again reviewed and analyzed by a human.

Hollis can approve a sentence saying that humans reviewed the coding twice. A claim that the first review covered every transcript would overstate it, since the stated level was at least 10% per theme.